**Q: How is Pair Team using Claude?**

Neil Batlivala, CEO of Pair Team, describes two effects in his testimonial on Anthropic's healthcare solutions page. Claude is accelerating how Pair Team designs and ships software across healthcare and public assistance, and it is shaping the company's architecture "toward fully autonomous agents." He frames Pair Team's work as "building the safety net of the future." According to Batlivala, these two effects are what allow the company to scale high-quality care management to millions of people who have historically been left out.